**Q: Where did the "List Tools" button go in the MCP Inspector?**

Version 2 of the MCP Inspector doesn't have it. In version 1 of this browser-based tester from the Python MCP SDK, you opened the Tools tab and clicked "List Tools" to see every tool your server provided, such as `read_doc_contents` and `edit_document` with a description of each. In version 2, the Tools tab lists your tools directly, with no button to press. Since `mcp dev mcp_server.py` now starts version 2 (which needs Node.js 22.19 or later), turn on the switch on your server's card, open Tools, and look at the list there.